A backend engineer on a recipe and meal-planning service likes the idea of a cheap model consulting a smarter one, but he worries about plumbing. He expects to catch an intermediate response, make a second call and send the result back, which would complicate his request handler.

With the advisor tool, in beta on the Claude API under the header `advisor-tool-2026-03-01`, the exchange happens inside a single `/v1/messages` request. The executor model signals that it wants advice, Anthropic runs the higher-intelligence advisor model server-side, and the executor continues with that advice. The application makes no extra round trips for any of this.

His handler does need to cover one exception. A turn can pause mid-call, and the application resumes such a turn with a follow-up request. Apart from that, he adds the `advisor_20260301` tool to `tools` and sends one request as usual.